A `github_repository` resource mounts a GitHub repository into a Claude Managed Agents (beta) session. The PHP SDK expresses it as an associative array with four keys: `type`, `url` for the repository address, `mount_path` for the mount location and `authorization_token` for the GitHub token. The array is one element of the `resources` argument when the session is created with `$client->beta->sessions->create`.

```php
resources: [
    [
        'type' => 'github_repository',
        'url' => 'https://github.com/org/repo',
        'mount_path' => '/workspace/repo',
        'authorization_token' => 'ghp_your_github_token',
    ],
],
```